# Design note: a read-only inventory job built on the Anthropic Go SDK

**Goal.** The job reports on an organization's plugins, its plugin marketplaces and the permissions of selected RBAC (role-based access control) roles. It changes nothing, so it relies only on List methods under `client.Beta.Organization`. All of them are beta, send GET and return a `*pagination.PageCursor` page.

**Calls made once for each plugin.** Three sub-resources of `Plugins` accept the plugin ID as their string argument.

- `Plugins.Versions.List` takes `anthropic.BetaOrganizationPluginVersionListParams`, reads /v1/organizations/plugins/{plugin_id}/versions and pages over `anthropic.BetaPluginVersion`. That path also accepts POST through `Versions.New` (with `anthropic.BetaOrganizationPluginVersionNewParams`, returning `*anthropic.BetaPluginVersion`), which creates a version and therefore stays out of this job.
- `Plugins.InstallationSettings.List` takes `anthropic.BetaOrganizationPluginInstallationSettingListParams`, reads /v1/organizations/plugins/{plugin_id}/installation_settings and pages over `anthropic.BetaPluginInstallationSetting`.
- `Plugins.Shares.List` takes `anthropic.BetaOrganizationPluginShareListParams`, reads /v1/organizations/plugins/{plugin_id}/shares and pages over `anthropic.BetaPluginShare`. Shares offers no other method.

**Call made once for each role.** `RBACRoles.Permissions.List` needs an `rbacRoleID` and `anthropic.BetaOrganizationRBACRolePermissionListParams`. It reads /v1/organizations/rbac_roles/{rbac_role_id}/permissions and pages over `anthropic.BetaRBACRolePermission`. Listing is all that the Permissions resource supports.

**Call made with no ID.** `PluginMarketplaces.List` takes only `anthropic.BetaOrganizationPluginMarketplaceListParams`, reads /v1/organizations/plugin_marketplaces and pages over `anthropic.BetaPluginMarketplace`. If a single record is needed later, `PluginMarketplaces.Get` fetches `*anthropic.BetaPluginMarketplace` from /v1/organizations/plugin_marketplaces/{marketplace_id}. `Update` posts to that path and returns the same type, and the job excludes it because it writes.